**Fast mode in Claude Code on Claude for Government: available or not?**

Not available. When the Claude Code command-line tool is connected to Claude for Government, where Claude Code is in early access, you can't use fast mode. You can tell you're on this setup by running `/status` inside Claude Code after sign-in: **API provider** reads **Cloud gateway**, and **Gateway URL** shows your agency's gateway address.

Fast mode isn't the only missing feature. The tool also has no access to Claude Code features that require a claude.ai account, such as cloud sessions, Remote Control, and cloud scheduled tasks.